Six numeric levels, from 0 up to 5, serve deep-dive comparisons of competitors' features. Zero marks a capability that is not available; 1 marks one that barely functions or is in early beta; 2 marks one that exists with significant gaps. Meeting basic needs without differentiation scores 3, being fully-featured and well-executed scores 4, and setting the best-in-class standard that others aspire to scores 5. This is the detailed scale offered by the competitive-brief skill in Anthropic's product-management plugin.